Four of the five Claude models associated with reasoning token budgets are missing from two platform listings. Claude Mythos Preview, Claude Sonnet 4.6, Claude Opus 4.6 and Claude Opus 4.5 are all absent, which leaves Claude Haiku 4.5, called through the Messages API, as the single available entry. The feature in question is extended thinking (`thinking.type: "enabled"` with `budget_tokens`). The two platforms with this narrowest support are Microsoft Foundry hosted on Azure and Amazon Bedrock, meaning the Bedrock offering that is not bedrock-runtime.